`/v1/messages` stands alone under "Applicable endpoints" in the data handling information for Claude citations, the feature that links claims in a response to supporting passages in supplied documents. Two statuses attach to that endpoint. HIPAA is Eligible, and zero data retention (ZDR) is Eligible with restrictions that apply to Covered Models. No second endpoint is named for either status.